"Review one or two contracts yourself, without a run." is the closing sentence of a sample system prompt for a Claude Managed Agents (beta) agent with dynamic workflows enabled. It marks the small tasks that the agent handles alone. The sentence before it names the large task, reviewing more than a few contracts, that calls for a workflow run with parallel reading. Prompts for other domains follow the same two-part shape: they list the run-sized tasks, such as scanning a whole repository or checking many sources, and then the small ones that need no run.